**Nudging a game-testing bot mid-run**

A game studio runs an agent on Claude Opus 5.6 that loads levels, replays inputs and files bugs. Testers watch a live feed, and it sometimes sits unchanged through a long stretch of actions. The developer wants to prompt for a status note only when that happens.

The pattern called "Reminding a quiet agent to send progress updates" fits. Progress updates (beta) are the short notes that Claude writes between tool calls, and Claude Opus 5.6 writes fewer in long tool chains and at higher effort. The pattern has two parts:

1. Count the silent tool-calling steps.
2. Send a turn-scoped system message that asks Claude for an update.

Spotting an update is simple with `display: "updates"` and the `thinking-display-updates-2026-08-18` beta, since every `thinking` block with text is then an update. On Claude Opus 5.6, shorter remarks arrive as `text` blocks instead.